Writing a prompt that is clear and direct, making it specific, giving it structure with XML tags and providing examples are four techniques taught on Claude Academy, each in a lesson of its own. A person who wants to study them in that order can take the course "Claude with Amazon Bedrock" and go to the part named "Prompt engineering".